A lawyer using the Litigation Counsel Plugin (`litigation-legal` in anthropics/claude-for-legal) who wants to read or edit the story of one case works with two files. The narrative intake, along with theory and posture, is in `matter.md`. The sequence of events is logged in `history.md`, which only grows by appending. Both sit in that matter's own folder, `matters/[matter-slug]/`, the human-facing layer of the portfolio data.